For a first look at the spans that the Anthropic TypeScript SDK produces, printing them in the terminal is enough. The OpenTelemetry provider for this is built from the inside out: an exporter that writes to the console, a processor that holds the exporter, and a provider that holds the processor. Their names in `@opentelemetry/sdk-trace` are `ConsoleSpanExporter`, `SimpleSpanProcessor` and `TracerProvider`. Register the result ahead of the first call that should be traced.

```typescript
const exporter = new ConsoleSpanExporter();
const processor = new SimpleSpanProcessor({ exporter });
const provider = new TracerProvider({ spanProcessors: [processor] });
trace.setGlobalTracerProvider(provider); // trace is from @opentelemetry/api
```